A wedding photographer cancelled a bill after a couple called off their booking, yet it still turns up when she lists what hasn't been paid. The invoice-chase skill in Anthropic's small-business plugin covers this Airwallex behavior. A voided Airwallex invoice keeps `payment_status: UNPAID`, so a list filtered on payment status alone includes invoices that nobody owes.

The skill says to always pass a second filter on the invoice's `status` field alongside the payment filter:

```
payment_status: UNPAID
status: FINALIZED
```

The alternative it gives is to drop any row whose `status` is `VOIDED`. Either approach removes the photographer's cancelled invoice from the list, so the couple isn't chased for money they don't owe.